Marcus runs a small online shop and has an agent building an inventory tool for him. Partway through, he types that he needs a database. He has never signed up with any database provider, and he doesn't want the work to stall until he returns from packing orders.

The Aiven plugin for Claude includes a skill for this moment, called aiven-getting-started. Its description reads: "Get an agent from zero to a working Aiven service, with or without an Aiven account, without stopping to wait for a human." The skill is for use when the user asks for a database or data service, with PostgreSQL given as an example. Both of Marcus's worries are addressed in that description: an existing Aiven account is optional, and the agent is meant to keep going without pausing for a person.